A long list of numbers, each falling between -1 and +1, is how the Claude Academy course on Claude with Google Cloud's Vertex AI describes the numerical representation of a piece of text. To get that list, a developer feeds the text into a model built for the job. The list that comes out is called the embedding, and the model that produces it is called an embedding model.